**The unfiltered `query` stream**

The `query` stream of the Claude Agent SDK, in Python and TypeScript alike, consists of raw message objects when your loop applies no filtering. Those objects include system initialization and internal state along with the content a person wants to read. The extra detail helps during debugging and is noisy the rest of the time, which is why message handling inside the loop typically selects human-readable parts.